A recipe app asks Claude to turn pasted text into ingredient lists, then repairs the reply with regular expressions when a field goes missing. The same app has a shopping-cart tool that fails whenever its arguments arrive in the wrong shape.

Two Claude Platform features replace the repair code. Structured outputs make Claude's response follow a JSON schema that the developer gives, which covers the ingredient list. Strict tool use, a Messages API feature, makes Claude's tool inputs follow the tool's JSON Schema, which covers the cart call. One governs the answer and the other governs tool arguments.

If the app already defines a recipe type in code, the typed structured output helpers in the SDKs save writing the schema by hand. They build the JSON schema from that type and parse Claude's response back into it.